# Notes for C# and Go developers polling sessions on self-hosted Claude Managed Agents

A C# or Go service that lists sessions and reads their state has three assumptions to revisit when its target is a self-hosted Claude Managed Agents server.

## `Status` isn't always a string

Agents on a self-hosted server can be paused. For as long as the pause lasts, `Status` on that agent's open sessions is an object. (Other languages call the field `status`.) Code that compares the value to a string needs a branch for the object case. The same service should expect `400` errors if it tries to start a session, send a message, or confirm a tool call for the paused agent.

## `Status` doesn't report retries

A `switch` arm for `rescheduling` is dead code here, because the server never produces that value, and a list filtered on it comes back with nothing. A session that is retrying still reads `running`. To spot the retry, look at `session.error` events and check whether `RetryStatus` has the type `retrying`. Teammates working in Java or PHP will see the field as `retryStatus`, and its base name is `retry_status`.

## A list call can take a minute and still fail

When the server is under load, it may hold a list request for up to 60 seconds and then answer with a `529` error. The response includes a `retry-after-ms` header, and the client should wait that long before trying again. A poller can lower the load in two ways: ask for smaller pages, or keep fewer list requests in flight at once.